Zingage, a startup whose AI agents automate care coordination for home care agencies, evaluated two Claude models for its platform: Claude Sonnet 4.5 and Claude Opus 4.5. According to Anthropic's case study on the company, Zingage found that Sonnet offered the best balance of cost, quality, and latency for the majority of its workflows. The finding is Zingage's own and is stated for most of its workflows, not all of them.